Kwame is wiring up an agent for a property management firm and wants a "think first, act later" step. He is sketching a custom wrapper that would intercept each action and discard it during the first pass.

The Claude Agent SDK already provides this as plan mode, in which the agent writes a detailed execution plan and doesn't modify files, run commands or make changes. Enabling it takes a single setting:

```python
permission_mode="plan"
```

With that value, the agent analyzes requirements, proposes solutions and outlines steps, so Kwame can drop the wrapper. Because his application is headless, he should know what the Claude Cookbook reported on September 12, 2025: the agent tried calling its `ExitPlanMode()` tool, which matters only in interactive mode, and a follow-up query with `continue_conversation=True` had it carry out the plan in context.